User profiles are usable by organizations that access Claude through a cloud platform. The feature lets Anthropic tell apart the traffic of each end customer, a customer who uses Claude through your product, and cloud platform users start from the guidance titled "Use user profiles on a cloud platform." One caution applies to zero data retention (ZDR): if you plan to offer it to end customers there, ask your account team first whether you can.